**Anthropic SDK for Rust instead of cURL in Claude Code**

Developers working in Rust projects with Claude Code 2.1.352 get the Anthropic SDK for Rust from Claude rather than a suggestion to use cURL. Anthropic's changelog for that release attributes the difference to one addition: Rust became a language covered by the Claude Code skill named `/claude-api`.